After reading Claude's assessment of a customer's breach letter, a commercial counsel at a software vendor asks what happens next and whether she will have to re-enter everything.

The `/demand-received` skill in Anthropic's claude-for-legal litigation-legal plugin ends with a handoff that follows the user's choice among four paths:

- Creating a matter goes to the `matter-intake` skill, pre-populated.
- Responding with a counter-demand goes to the `demand-intake` skill, also pre-populated.
- Linking the letter to an existing matter updates `related_matters` in the matter log, `_log.yaml`.
- Treating the demand as standalone needs no further action.

If she decides to answer the customer with her company's own demand, the work moves to `demand-intake` with fields already filled in. If she decides that the letter warrants a new matter, `matter-intake` starts pre-populated in the same way.